After a defect has been traced to a supplier and before the request for quotes from an alternate source is built, corrective action has to be put on record, including the change to be made at system level. Anthropic's Claude for Manufacturing plugin does this in the third step of `supplier-escape-to-alternate-source`. The system-level change goes under D7, and the document that holds it is the 8D corrective action report.